**Pulling a slider from one point to another**

Moving a slider handle from `[200, 300]` to `[600, 300]` takes a press at the first point, a drag to the second and a release. Claude API computer use packs those three steps into one action:

```json
{"type": "tool_use", "id": "toolu_...", "name": "left_click_drag", "toolset_name": "computer", "input": {"start_coordinate": [200, 300], "coordinate": [600, 300]}}
```

That is `left_click_drag` from `computer_toolset_20260801`. Gestures beyond what it can describe are assembled from `mouse_move`, a click-free cursor move that doubles as a hover, plus `left_mouse_down` to press and `left_mouse_up` to release.